A code review procedure in an Agent Skill for Claude can be written as four numbered actions: analyze the code structure, check for potential bugs, suggest improvements, and verify adherence to project conventions. That layout meets one of the writing checks to run before sharing a Skill. Two related checks ask whether the same terms are used all the way through and whether examples show specific cases instead of abstractions. On Anthropic's checklist the three read "Workflows have clear steps," "Consistent terminology throughout" and "Examples are concrete, not abstract."